Data residency in Claude Managed Agents can be set on the agent definition by pinning `model.inference_geo`, and the geography can be overridden for a single session through `agent_with_overrides`. The workspace has its own policy, `allowed_inference_geos`, whose interplay with the pin is a subject of its own, as is the question of where the pin is enforced. A guided tutorial in anthropics/claude-cookbooks works through each of these: `CMA_pin_inference_geo.ipynb`.